`sandbox_egress_restricted` is the single endpoint-specific error code listed for Approve Spend Limit Increase Request, a beta organization endpoint of the Claude API. The endpoint is called as `POST /v1/organizations/spend_limit_increase_requests/{spend_limit_increase_request_id}/approve`, and it approves a member's pending request for a higher spend limit. When it fails with `sandbox_egress_restricted`, the HTTP status is 403. The general HTTP errors that any Claude API method can return remain possible as well.